**Q: For the middle run of my Claude Code effort test, I just type `claude` with no flag and I'm on the default level, right?**

Not necessarily. A level from low through xhigh that you set earlier with `/effort` carries over into later sessions, so plain `claude` may start at that inherited level. Launch normally, then reset the level inside the session. When comparing low, default and max effort, the default run begins from the previous run's folder like this:

```bash
cd .. && mkdir effort-default && cd effort-default && claude
```

Once Claude Code is open, run:

```
/effort auto
```

That command resets effort, the setting for how hard the model works on a task, to the default of the model you are using. Paste your test prompt after the reset.